Claude Opus 5, Claude Sonnet 5, Claude Fable 5, Claude Mythos 5 and earlier models can lose every part of the prompt cache when the top-level effort changes between Claude API requests: tools, system prompt and messages can all miss. On other models, such as Claude Opus 5.5, the same change is narrower. The cached tools and system prompt are kept, and the messages are the only part that can miss.